brand-voice-agent-handoff is one of the 12 AI agent skills in Brand Tone Skills - Automations.app, a plugin in the Claude marketplace. According to the plugin's listing, the skill starts from an approved brand voice guide and converts it into concise, reusable AI writing context, templates and review instructions. It is intended for handing brand rules to ChatGPT, Claude or other AI agents.